**I'm sending the same prefix to the Claude API over and over with `cache_control` set, and cache reads are always 0. What now?**

Something in your prefix differs between requests even though it looks the same. This is called a silent invalidator: a change that breaks prompt caching without raising any error. Caching on the Claude API matches exact bytes, so a timestamp, a reordered JSON key or a different tool in the list is enough.

When `usage.cache_read_input_tokens` stays at zero across repeated requests, capture the rendered prompt from two of them and diff the bytes. Ignore the `cache_control` markers in that comparison, since they aren't invalidators. The difference that remains in the supposedly shared part is the culprit.